# Troubleshooting Custom UI in the Email Agent Demo

These checks apply to the UI State and Components System of the email agent demo (anthropics/claude-agent-sdk-demos), where TypeScript actions and listeners update stored state and React components display it.

## The component does not appear

1. Open `ComponentRegistry.ts` and confirm that the component is registered.
2. Look for errors in the browser console.
3. Compare the component ID that the action returns with the ID in the registry. They must match.

Placement is a possible source of confusion. React components live beside `ComponentRegistry.ts` in `client/components/custom/`. The folder `agent/custom_scripts/components/` has a similar name but is meant for component metadata, not React code.

## Data is not saved

1. Check that the database has a `ui_states` table, and run the migration if it is missing.
2. Make sure the same state ID is used in every get and set call.
3. Read the state update logs in `.logs/ui-states/`, found under `agent/custom_scripts/`.

## The screen does not update live

1. Confirm that the WebSocket connection is active.
2. Check the browser console for WebSocket errors.
3. Verify that `UIStateManager`, the backend class responsible for template discovery, hot reload and database operations, is initialized in `server.ts`.

## Where the relevant code is

State templates are in `agent/custom_scripts/ui-states/`. The code that writes state is in the sibling folders `actions/` and `listeners/`, the latter including `task-extractor-listener.ts`, so those are the places to search for a mismatched state ID. Backend state management is implemented in `ccsdk/ui-state-manager.ts`, and backend component management in `ccsdk/component-manager.ts`.